**Installing the GLib development package for a Zoom Video SDK build**

The GLib development package, `libglib2.0-dev`, is what a developer installs when CMake cannot locate GLib during a Zoom Video SDK for Linux build. One apt command does it:

```bash
sudo apt install -y libglib2.0-dev
```

This is the remedy that the partner-built Zoom plugin for Claude records in its "Common Build Errors" guide, and the CMake message that calls for it reads "Could not find glib-2.0".